One workstation in a university physics lab won't show the lab's spending note above the Claude message box, though the machines beside it do. Tomasz, the graduate student who looks after the lab's computers, is about to rewrite the shared settings when he searches that machine's `main.log`, in the logs directory, for `sessionStatusLine`. He finds this entry:

```
sessionStatusLine.platformOverrides ignored
```

The spending note is the status line of Claude Desktop on third-party (3P), a line of text printed by a program the organization installs and switched on with the `sessionStatusLine` key. A Claude Desktop version before 4.16336.0 writes this message. The remedy is to update Claude Desktop on that device. Tomasz updates the workstation, restarts the app, and searches the log once more.